Ingrid operates a Model Context Protocol (MCP) server for a library catalogue. Its logs show failures whenever a client sends a stop message with an ID the server has never seen, an ID for a search that already finished, or a garbled body. Her handler throws an exception each time, and she is drafting error replies to send back.

MCP version 2026-07-28 recommends a simpler path. Invalid cancellation notifications SHOULD be ignored, and it lists three kinds: unknown request IDs, already completed requests and malformed notifications. Ignoring them maintains the "fire and forget" nature of notifications while allowing for race conditions in asynchronous communication, such as a cancellation arriving after the work is done.

Ingrid drops the error replies and has her `notifications/cancelled` handler return quietly in all three cases.